**Two clicks to restore Claude usage**

Restoring usage with an available offer takes two clicks on a button labeled "Reset for free": the first starts the action and the second confirms it, after which there is no undo. The button sits under **Limit resets** on the Settings > Usage page, reachable from Claude on the web, Claude Desktop, or Claude Mobile. This is the way to redeem a limit reset, which eligible Claude plans receive occasionally.